The manager of a hardware store's paint counter okays a twenty-gallon custom mix, the developer's code passes that yes along, and the agent still waits.

Approval is only the first of two replies. In a Claude Managed Agents session created with async tools (`async_tools={"type": "enabled"}`), an `agent.custom_tool_use` event, meaning a call that your code executes, with `evaluated_permission` set to `ask` takes a `user.tool_confirmation` first. After the server echoes that confirmation with `"allow"`, run the tool and send a `user.custom_tool_result`. In Python:

```python
confirmation = {"type": "user.tool_confirmation", "tool_use_id": call.id, "result": "allow"}
client.beta.sessions.events.send(session.id, events=[confirmation])

# after the echo arrives on the stream and the tool has run
result = {
    "type": "user.custom_tool_result",
    "custom_tool_use_id": call.id,
    "content": [{"type": "text", "text": text}],
    "is_error": False,
}
client.beta.sessions.events.send(session.id, events=[result])
```

The ID field has a different name in each reply. When an `agent.tool_use` or `agent.mcp_tool_use` call is marked `ask`, the client sends the confirmation alone.